Enterprise Admin API keys authenticate programs that administer a Claude Enterprise organization, the kind managed in claude.ai. The Admin API takes this key, and the Compliance API takes it too. The same is true of every other API listed on the Enterprise Admin API key scopes page. What a given key reaches is set by its scopes, and like any Admin API key it can't call Claude.